Measuring a latency improvement requires a reference point with no latency lever applied. For its reference, the Claude Cookbook's guide to latency on the Claude API runs a simple agent loop and leaves the model's effort setting at its default. Results tables label that configuration "Opus 5.5 · medium": the model is Claude Opus 5.5, and medium is the effort level it uses by default.